A résumé-polishing service learns that its Claude model now has an end date. The developer's plan is to change the model name in the main endpoint the evening before and leave a few background jobs for later.

Both parts of that plan conflict with how migration from a deprecated model works. All usage has to move before the retirement date, background jobs included, because requests fail once the model is retired. The destination can be the recommended replacement that Anthropic names or another active model.

Anthropic's advice replaces the last-minute swap with four habits:

1. Test the application thoroughly on the new model well before the retirement date, measuring how it performs on résumé tasks.
2. Update the code to the replacement as soon as possible.
3. Check the deprecation documentation regularly.
4. Contact the support team for migration help or questions.